Each host that a Claude Code session reaches through the self-hosted Agent Proxy gets a certificate that the proxy signs. Sessions therefore have to trust the authority behind those signatures, and the thing they trust is that authority's certificate, not its key. The authority is called the interception CA (certificate authority), and the proxy loads it from the PEM file whose path is set in `SELF_HOSTED_AGENT_PROXY_CA_FILE`.